A C# program that uses both the Files API and the Batch API of Claude Platform cannot guess one import from the other, because the Anthropic C# SDK nests the two at different depths. Types for `client.Files` are directly under `Anthropic.Models`, in `Anthropic.Models.Files`. Types for the Batch API have an extra `Messages` segment in their path, which gives `Anthropic.Models.Messages.Batches`.

```csharp
using Anthropic.Models.Files;            // directly under Models
using Anthropic.Models.Messages.Batches; // under Models.Messages
```